The signature-request skill in Anthropic's Legal Productivity Plugin (repository anthropics/knowledge-work-plugins) names three situations in which it should be used. The first is when a contract has been finalized and is ready to sign. The second is when entity names, exhibits and signature blocks need verifying before a document goes out. The third is when someone is setting up an envelope, meaning an e-signature request, with sequential or parallel signers.